**I'm new to `/claude-api build-eval`. Do I have to write a `summary.json` for each version I test, and what goes in it?**

It is optional. `summary.json` sits in a variant directory (the folder for one evaluated version of your Claude app, such as `v1/`) and has four fields: `description`, `label`, `target` and `suspicious`.

The `target` field takes one of four values: `"system_prompt"`, `"skill"`, `"tools"` or `"code"`. A variant that rewrites the system prompt would use `"target": "system_prompt"`.

If you skip the file, the report builder falls back to the first line of `change.md`, the note that explains what changed in the variant and why. A clear opening line there covers you when `summary.json` is absent.